Some months ago, Jonas uploaded a package of grant-writing helpers to Claude's desktop app. It works in one tab, yet it's absent when he switches to another or schedules a weekly job. He has been retyping the instructions by hand.

In Claude Desktop on third-party (3P), an uploaded plugin loads in tasks, chats, scheduled tasks, and Code sessions. When a plugin uploaded with an earlier version of Claude Desktop loads in only one tab, the remedy is to upload it again. Jonas does that on the **Plugins** page, provided his administrator hasn't restricted uploads.

One exception is worth checking. An uploaded plugin doesn't load where the organization's plugin of the same name loads. If Jonas's nonprofit distributes a plugin with an identical name, the organization's plugin is the one in use there.